Nadia, a graduate student on a tight budget, suspects she is still paying for a few services she signed up for long ago. She can't remember all their names, so searching Gmail for each one isn't practical.

If she is already using Claude in Chrome, Anthropic's browser extension, to clean promotional mail out of her Gmail, the same scan can help here. While going through an inbox, Claude can spot receipts and payment confirmations, including ones from services she may have forgotten. She asks as a follow-up in the same conversation:

```
While you're in there, can you find any recurring payment emails? I want to see which subscriptions I'm paying for and see if there are some I forgot to cancel.
```

The results help her see what she pays for and which subscriptions she meant to cancel.